**A brand-new run that reports idle first**

A dynamic workflow run in Claude Managed Agents (beta) can appear idle before it has ever been reported as running. This might happen when the session has hit its budget and a model request already in flight starts the run during the pause. Hitting the budget also pauses all runs that were open, leaving them open, and notifies you for those not yet idle. A run may go through several such pauses, alternating between two events: `status_running` on resume and `workflow_run.status_idle` on pause.